**Runbook: pointing a federated `ant` CLI job at a chosen workspace**

Use this runbook when the `ant` CLI authenticates to Claude Platform through Workload Identity Federation (WIF) and the federation rule is enabled for all workspaces or for more than one. Such a rule requires a `workspace_id` in the token exchange. A rule bound to a single workspace needs none, because the server selects its sole enabled workspace.

**1. Do not rely on the variable alone.** With no profile, `ant` does not pass `ANTHROPIC_WORKSPACE_ID` into the exchange.

**2. Create a federation profile**, a named configuration file, at `<config_dir>/configs/production.json`:

```json
{
  "version": "1.0",
  "authentication": {
    "type": "oidc_federation",
    "federation_rule_id": "fdrl_...",
    "identity_token": {
      "source": "file",
      "path": "/var/run/secrets/anthropic.com/token"
    }
  },
  "organization_id": "<organization UUID>",
  "workspace_id": "wrkspc_..."
}
```

**3. Name it in the environment.**

```bash
export ANTHROPIC_PROFILE=production
```

**4. Plan for a new exchange per workspace.** A minted token is scoped to the workspace named in its exchange. To work in another one, select a profile with that workspace's ID so that a new exchange takes place.

**5. Watch for Google Cloud settings.** The CLI also accepts a project, workspace ID and location for Claude Models on Google Cloud (Anthropic managed), through `--google-cloud-*` flags or `ANTHROPIC_GOOGLE_CLOUD_*` variables. They rank after the federation environment variables and ahead of the active profile. A job that depends only on the active profile switches to Google Application Default Credentials as soon as any one of these settings is present. `ANTHROPIC_PROFILE` ranks above the federation variables, and so above these settings.